Sofia has written a function that should run before her agent uses a tool and another for when the agent stops. She doesn't know where to attach them in the Claude Agent SDK.

Such callback functions are hooks, and they go in the `hooks` field of the agent options: `ClaudeAgentOptions` in Python, or the `options` object in TypeScript. The field is a dictionary in Python and an object in TypeScript. Its keys are hook event names such as `'PreToolUse'`, `'PostToolUse'` and `'Stop'`. Its values are arrays of matchers, each containing an optional filter pattern and the callback functions.

```python
async def before_tool(input_data, tool_use_id, context):
    return {}

async def on_stop(input_data, tool_use_id, context):
    return {}

options = ClaudeAgentOptions(
    hooks={
        "PreToolUse": [HookMatcher(matcher="Write|Edit", hooks=[before_tool])],
        "Stop": [HookMatcher(hooks=[on_stop])],
    }
)
```

The `Stop` entry omits the pattern, so it runs for every occurrence of that event.